Mei leads a support team and has sorted her staff's tasks into two spreadsheet columns, "AI can do" and "AI can't do." Half the tasks fit neither column, and the team keeps arguing about them.

Claude Academy's AI Capabilities and Limitations course offers a sliding scale in place of two boxes. Because generative AI writes word by word from what tends to follow what, a mechanism called Next Token Prediction, each task can be placed on a continuum. One end is the well-worn path, where the task resembles patterns a model has seen many times. The other end is novel territory, where patterns are sparse. Mei can put "summarize a ticket thread" and "reformat a reply template" near the well-worn end, and place questions about a rarely discussed fault toward the novel end, where her team verifies more.